Running Claude Opus 5 at its two top effort levels, `xhigh` and `max`, means keeping thinking enabled, because the Claude API answers with a 400 when either level is paired with `thinking: {type: "disabled"}`. That value is accepted at `high` and below. A request that omits the parameter thinks by default, the same as sending this fragment:

```json
{"thinking": {"type": "adaptive"}}
```

At no effort level does Claude Opus 5 hand back its raw thinking tokens.